**Asserting that a Claude Code policy mod turned a mod away**

To confirm that a policy mod (one an organization lists in `prependPlugins`) refused another mod, check the text of the error the refusal produces. With `claude-code/testing`, the mods load on the test's first call on `$`, so that call is the one that throws. Catch it, keep `error.message` in a variable, and compare the variable with `toMatch`. Below, the refused inline mod is `runner` and the policy mod is `acme-guard`; Claude Code v2.1.326 or later writes "hooks module left out" and older versions write "refused".

```typescript
let message = ''
try {
  await $.tool.call({ tool: 'Bash', command: 'ls' })
} catch (error) {
  message = error.message
}
expect(message).toMatch(/^runner: (hooks module left out|refused) by acme-guard/)
```